Terminal-Bench version 3.0, as Anthropic ran it on Claude Managed Agents on August 27 to 28, 2026, allowed more time and memory than the benchmark specifies. Time limits were multiplied by 2.5, giving 75 minutes to 20 hours per task and 5 hours for the median task. Memory was tripled, to between 6 GiB and 96 GiB. Scores are raw pass rates over 148 attempts per model, and single runs swing by 5 to 11 points. They cannot be compared with the public leaderboard or with the Terminal-Bench 4.0 results in the Claude Opus 5.5 system card.